**I assumed enabling CMEK re-encrypts our whole history under the new key. Is that how it works?**

That assumption is wrong for Claude Platform. Customer-managed encryption keys (CMEK) aren't retroactive: the dividing line is the moment your key takes effect. Data written before that point stays encrypted with Anthropic's key. A file your team uploaded through the Files API last spring, ahead of key setup, is still under Anthropic's key today, whereas one uploaded after the key took effect is encrypted with yours.

Backups and snapshots are on the covered side, because they inherit your key. When you describe coverage to colleagues, state the date the key took effect, since older data falls outside it.